**Q: I only work on our API package. What changes if I start Claude Code there rather than at the top of the repo? I'm worried about losing the repo-wide rules.**

You keep them. At launch, Claude Code loads the CLAUDE.md of the directory you start in plus those of its parent directories:

```bash
cd packages/api
claude
```

This session loads `packages/api/CLAUDE.md` and the root `CLAUDE.md`, with no instructions from `packages/web/` in context.

File access is what narrows. Claude can reach only that subtree until you grant more, for example with `--add-dir` or `additionalDirectories`. Note too that project settings in `.claude/settings.json` aren't inherited from parent directories the way CLAUDE.md files are. Choose this start when work is scoped to one package or subsystem, including subdirectories of a repository that isn't a monorepo.